**One entry per selected finding**

Each finding chosen for a fix in the Claude Security plugin for Claude Code is tracked as one element of an array named `units`, inside one top-level object. In abbreviated form:

```json
{
  "units": [
    { "id": "F1", "title": "SQL injection in report export query", "status": "patch_written" }
  ]
}
```

A real entry carries further fields depending on its status. This object is the content of `patches.json`, which lives in the patch working ground under the report directory: `<report dir>/.claude-security-run/patch-<ts>/patches.json`.